# How to send Claude for Government audit events to Splunk

Claude for Government has no separate Splunk add-on for its Compliance API. The reference implementation for a Splunk HTTP Event Collector job is a small scheduled worker that polls the API, and most deployments connect their SIEM this way.

1. **Use the right host.** Requests go to the Claude for Government service hostname, the same one you use to reach the admin portal. They do not go to `api.anthropic.com`. If your network enforces a tenant restriction, it covers these requests as well.

2. **Poll on a fixed interval from a watermark.** The watermark is a stored time that tells the next run where to resume.

   ```http
   GET https://<claude-for-government-host>/gateway-api/v1/compliance/activities?since=<watermark>&limit=500
   x-api-key: <your-compliance-api-key>
   ```

3. **Forward every event** in the response to the SIEM's HTTP ingest endpoint.

4. **Drain the remaining pages.** While `has_more` is true, request the next page with `after_id=<last_id>`, taking `last_id` from the previous response. Both `last_id` and `first_id` are opaque cursors. Send them back exactly as you received them and never build one yourself.

5. **Move the watermark last.** Once `has_more` is false, set the watermark to one hour before the newest `created_at` value from the run. The one-hour overlap exists because an older event can arrive in the feed after a newer one. Deduplicate on the event `id` so the overlap doesn't produce repeated records.

6. **Keep the job running.** The API serves the most recent 30 days of activity, so a worker that lags by more than 30 days cannot recover the events in the gap.